**Prior Auth Review sample skill: when skills or Add doesn't appear**

The Prior Auth Review sample skill is uploaded by individual Claude.ai users through skills and the Add option. A user who doesn't see skills or Add should search Settings for "Code execution" and make sure it is on. On a Team or Enterprise plan, the user should contact their team admin.